**Code Review: limits of the service**

Code Review, Anthropic's hosted reviewer for GitHub pull requests (Team and Enterprise plans), posts findings and does nothing more. It never approves a pull request, and it never blocks one. It also does not push fixes. Claude flags the issues, and the judgment call remains with a human. Acting on a finding is the developer's job: fix the code, then push.